**Chatty question, sorry! I sent a resume, then waited and waited and nothing ever came back. Another time I got rate limited. Do I need to fetch a fresh token somehow?**

Keep the token you have. Under Resumable Messages (a Claude API beta), a resuming request is simply sent again with the same token when it fails with a 429, any 5xx error or a stream `error` event, or when the response never shows up. A 529 with the code `resumption_token_check_unavailable` belongs in that group too.

Coded errors are treated differently. A 400 whose code starts with `resumption_` has its own specific fix, and a `thread_` code is handled with the thread error steps. Retries that the API serves are billed and can run server tools again.